Oskar wants to rename an option in a command that a whole QA group already uses daily. Removing the old spelling overnight would break their habits.

The marketplace guide in the plugin-dev command-development skill recommends a deprecation warning for Claude Code slash commands. When the old flag is passed, the command states the version in which it was deprecated, the version in which it will be removed, the replacement with old and new usage, and a pointer to a migration guide. The template's wording includes:

```markdown
The --old-flag option is deprecated as of v2.0.0
It will be removed in v3.0.0 (est. June 2025)

Use instead: --new-flag

Example:
  Old: /command --old-flag value
  New: /command --new-flag value

See migration guide: /command migrate
```

After the warning, the command does not exit. It continues with the deprecated behavior and handles both old and new flags during the deprecation period.